Someone talks to Claude in a Slack channel for the first time, and that channel can then be set up in Claude Tag without anyone configuring it. Saving an allowed setting on a channel can have the same side effect, as can adding Claude to it in Slack, except where Claude is off. Claude Tag read-only mode permits all three actions, so such channels appear in the channel list of the beta Claude Tag API (Claude Enterprise organizations only).